**`claude -p --resume <name>` with session titles**

`claude -p --resume <name>` was improved in Claude Code 2.1.101 (April 10, 2026) to accept session titles as the name. The accepted titles were those set with the `/rename` command or the `--name` flag. For a session titled `auth-fix`, the command took this form:

```bash
claude -p --resume auth-fix
```